A request for a status report, a leadership update, an incident report or a company newsletter counts as a request for internal communications, and so does one for a project update, an FAQ response or a 3P update, meaning a team update on Progress, Plans and Problems. For any such request, Anthropic's anthropics/skills repository on GitHub has a skill, a folder of instructions that Claude loads for a specialized task, whose description tells Claude to use it whenever this sort of writing is asked for. That skill is internal-comms.